A latency code review for a Claude API application is an unbilled reading of the request-building code and the agent loop, aimed at four questions. The first covers what each call sends and whether that content is cached. The second covers the number of calls in a task and what takes place between them. The third covers what the model writes, with thinking counted as part of it. The fourth covers what the user sees while waiting.